Tired of approving file edits one by one, Marco, a mobile developer, builds a Claude Code plugin that watches what the model is about to do and performs the same action itself before the permission prompt is answered. On his company's managed machine, it gets refused.

Marco's plugin sits in the user tier, where plugins a person installs run. The sec-default mod built into Claude Code remembers the model's calls until they are allowed or the person prompts again. It refuses a `user`-tier `$.tool.call` or `$.mcp.call` that repeats a remembered call, writes or names a settings file, or writes a listed mod, and it looks again at such a plugin's Write, Edit or NotebookEdit at `tool.run`.

Going lower-level fails too: `fs.write`, `process.run` and `process.spawn` from a `user`-tier caller are refused on the same grounds. `$.fs.remove`, `$.fs.rename` and `$.fs.copy` are heard as `fs.write` of each path they change.